**What to return when a connector's refresh token expires**

An expired refresh token is a case that the authorization server behind a Claude MCP connector has to report properly. Failed refreshes are one common reason that Claude shows "Authorization with the MCP server failed." A developer investigating that message should look at the error response sent on expiry. The error code in it should comply with RFC 6749.